`AccountRootAdmin`, `AllowAnthropicCMEKCrypto` and `AllowAnthropicCMEKDescribe` are the three Allow statements in the AWS KMS key policy for Claude customer-managed encryption keys (CMEK). The first gives the customer's account root `kms:*`. The second lets Anthropic's role encrypt and decrypt when the organization UUID matches, and the third lets it describe the key. The placeholders take the AWS account ID and the Anthropic organization ID.

```json
{
  "Version": "2012-10-17",
  "Statement": [
    {
      "Sid": "AccountRootAdmin",
      "Effect": "Allow",
      "Principal": {
        "AWS": "arn:aws:iam::<AWS_ACCOUNT_ID>:root"
      },
      "Action": "kms:*",
      "Resource": "*"
    },
    {
      "Sid": "AllowAnthropicCMEKCrypto",
      "Effect": "Allow",
      "Principal": {
        "AWS": "arn:aws:iam::915198916910:role/anthropic-cmek-client-us"
      },
      "Action": ["kms:Encrypt", "kms:Decrypt"],
      "Resource": "*",
      "Condition": {
        "StringEquals": {
          "kms:EncryptionContext:anthropic:org_uuid": ["<ORGANIZATION_UUID>"]
        }
      }
    },
    {
      "Sid": "AllowAnthropicCMEKDescribe",
      "Effect": "Allow",
      "Principal": {
        "AWS": "arn:aws:iam::915198916910:role/anthropic-cmek-client-us"
      },
      "Action": "kms:DescribeKey",
      "Resource": "*"
    }
  ]
}
```